Showing a user everything from a Claude turn that used server tools, or continuing the conversation after it, can take more than the most recent Messages API response. If the turn was paused and continued one or more times, the closing response holds just its final portion. The earlier portions are in the responses that ended with the `stop_reason` value `pause_turn`, so those need to be retained too.